**Q: Can I see how many tokens a Managed Agents session wrote to the prompt cache, split by how long the entries last?**

Yes. The `usage` object of a Claude Managed Agents session (beta) includes an optional `cache_creation` object, which reports the tokens used to create prompt cache entries, broken down by cache TTL (time to live). It has two optional integer counters:

- `ephemeral_1h_input_tokens` counts tokens used to create 1-hour ephemeral cache entries.
- `ephemeral_5m_input_tokens` counts tokens used to create 5-minute ephemeral cache entries.

In the response to `POST /v1/sessions` it looks like this:

```json
"cache_creation": {
  "ephemeral_1h_input_tokens": 0,
  "ephemeral_5m_input_tokens": 0
}
```

Both counters cover cache creation only. Tokens read back from the cache appear in a separate field, `usage.cache_read_input_tokens`.